**Q: An incognito chat in Claude leaves no trace at all, even on my company's Team account, right?**

Not quite. An incognito chat isn't saved to Claude's memory or to your chat history, but in Team and Enterprise organizations it remains available to owners through data exports. It's also subject to the organization's existing data retention policies and is retained for at least 30 days for safety purposes.

Incognito chats are available on all Claude plans: Free, Pro, Max, Ultra, Team and Enterprise. To start one, begin a chat outside of a project and click the ghost icon in the upper right corner. Close the incognito chat when you want Claude to start remembering your conversations again.